**Why high-resolution files use more tokens**

Two images of the same dimensions use about the same number of input tokens on the Claude API, even if one is dense with detail and the other is nearly empty. A higher-resolution copy of an image uses more tokens than a lower-resolution copy showing the same thing. PDFs behave the same way. The reason is the rule by which these inputs are tokenized: the API counts pixel area, charging approximately one token per 28×28 patch, so resolution drives the cost rather than information content.